A telecom provider's approval bot makes one extra call per waiting employee to learn their current Claude cap and spending so far. With a long queue it starts receiving 429 Too Many Requests, since all eight Spend Limits API endpoints share 60 requests per minute per organization.

The extra lookups can mostly go. Each pending increase request returned by `GET /v1/organizations/spend_limit_increase_requests` carries a live `spend_summary` holding the requester's current effective spend limit and period-to-date spend, which is enough to decide on.

The bot still needs a null check: `spend_summary` might be `null` on a pending request if it could not be computed, and it is `null` on approved and denied requests. In the pending case, `GET /v1/organizations/spend_limits/effective` reports the member's limit and spend. The API is for Claude Enterprise organizations only, and these reads need an Enterprise Admin API key with `read:spend_limits`.